InfiniteWatch MCP is a read-only connector for Claude. Its marketplace listing says that it retrieves and analyzes data that already exists in InfiniteWatch. The listing also names five things the connector cannot do with customer interaction data: create it, modify it, delete it, perform bulk exports of it, or send it.